Over two years, a fitness-coaching agent on the Claude API has collected paragraphs of instructions, several skills and wordy explanations for each of its tools. Its developer suspects that much of this text is dead weight and wants it reviewed.

Prompts, skills and tool descriptions together form the prompt surface. Auditing that surface is one part of input-token hygiene, which is a free win: a lever that lowers cost without lowering output quality.

The claude-api skill offers two routes. The `prompt-audit` subcommand audits the prompt surface alone, which suits a developer who only wants that text examined. The broader workflow runs the same audit as one sub-lever of input hygiene, alongside request shape, caching, loop structure, output, batching, effort and model:

```
/claude-api cost-optimize
```

If the real goal is a smaller bill overall, the second route already includes the first.